The transcription bot described in the Zoom plugin's "Transcription Bot (Linux)" guide (partner-built plugin for Claude, repository anthropics/knowledge-work-plugins) enters a Zoom meeting as a visible participant. Once inside, it captures the meeting's raw audio and streams it to a transcription service. AssemblyAI and Whisper are the examples the guide gives for that service. Transcription can happen in real time or after the meeting has ended.